**`SkillToolOutput` and `background: true`**

`SkillToolOutput`, the skill tool output in the Claude Agent SDK for TypeScript, began carrying a background marker in version 0.3.218. When a forked skill was dispatched as a detached background agent, the output reports this field:

```ts
background: true
```

An application reading the skill's output can check the field to learn that the forked skill was handed to a detached agent running in the background.